Omar set up a catalog of Claude Code add-ons for his game studio and gave it an official-sounding name. After an update, the catalog stopped loading on his machine, and a new hire couldn't add it at all.

Such a catalog is a plugin marketplace, and its name is the thing to check. Claude Code 2.1.280 (September 22, 2026) changed how it treats plugin marketplaces whose name imitates a reserved marketplace name. They became refused when someone tries to add them, which matches the new hire's experience. If one had already been added, it stopped loading, which matches Omar's.

Having added the marketplace before the update gives no exemption. If the studio's name imitates a reserved one, Omar needs to give the marketplace a name that doesn't.